No pricing premium, maximum availability and uptime, and dynamic routing toward regions with available capacity all come with one of the two endpoint types for Claude on Amazon Bedrock's `bedrock-runtime` endpoint. The fit is best for applications where data residency is flexible. These traits describe global endpoints, the recommended option, as opposed to regional endpoints that keep traffic routed through specific geographic regions.